**Q: I've used integrations that push content into other tools without asking. Does Email Design & Copy - Automations.app automatically turn every email into a Poptin campaign?**

It doesn't. In the Email Design & Copy - Automations.app plugin from the Claude marketplace, the Poptin step belongs to the `prepare-poptin-campaign` skill, and that skill acts only after the user opts in. Once you have opted in, it takes approved email HTML and copy and turns them into a Poptin Campaign import package. The skill also checks capability first: it verifies whether a connected Poptin MCP (a Model Context Protocol connection to Poptin) supports the draft action you requested.